**A detailed prompt for limiting Markdown in Claude's long-form writing**

*One-line rules aren't precise enough for my reports. I want prose, but code blocks must survive. What does a fuller instruction look like?*

For current Claude models, give detailed, explicit guidance. This is an excerpt from a sample prompt block:

````text
<avoid_excessive_markdown_and_bullet_points>
When writing reports, documents, technical explanations, analyses, or any long-form
content, write in clear, flowing prose using complete paragraphs and sentences. Use
standard paragraph breaks for organization and reserve markdown primarily for `inline
code`, code blocks (```...```), and simple headings (## and ###). Avoid using **bold**
and *italics*.

DO NOT use ordered lists (1. ...) or unordered lists (*) unless: a) you're presenting
truly discrete items where a list format is the best option, or b) the user explicitly
requests a list or ranking
</avoid_excessive_markdown_and_bullet_points>
````

Code and simple headings stay, and lists get two exceptions. Depending on the model, such strictness can suppress needed structure; on Claude Fable 5.1, remove or shorten it.